**Confirmation applies to input, not to state**

Confirming a call in a Claude Managed Agents session with async tools (beta, header `managed-agents-2026-04-01`) approves that call's input and nothing more. It doesn't extend to the files or the shell state the call will read. Because the agent calls tools from scripts and other calls can proceed during the wait, they can alter files, move the shell's working directory, or change its environment variables before the confirmed call starts.